Nadia renamed a folder while building her first Claude Code plugin, and its commands disappeared. The **Errors** tab in `/plugin` shows:

```text
commands path not found: <absolute path>
```

The guidance with it reads `Check that the path in your manifest or marketplace config is correct`.

Claude Code took a path from her `plugin.json` manifest or from the marketplace entry, resolved it against the plugin root, and found nothing at that location. The same message appears for `skills`, `agents`, and `hooks`.

The path printed in the message is the absolute path that Claude Code checked, so Nadia compares it with what's on disk. She can either fix the path or create the missing directory. She then reloads at the Claude Code prompt:

```text
/reload-plugins
```

Manifest paths are relative to the plugin root and start with `./`.